Employees at a hiking-gear brand use Claude to analyze sales data, and shoppers get a free trail-suggestion feature that also runs on Claude. The developer responsible for both put them in one AWS account long ago and now wants that account connected to the company's Anthropic organization.

Linking in Anthropic's Verification Portal has a prerequisite for companies with both kinds of use: keep internal use and customer use in separate cloud accounts. Internal use covers assistants, coding help, or data analysis for you or your team. Customer use is a product or service that people outside the business use, even when it's free or its end users can't prompt the model.

The developer should therefore split the two workloads before linking. For an AWS account or a Google Cloud project, the portal can ask what the account is used for, and changing the answer later requires Anthropic support.